A developer is building a travel dashboard on the Claude API. One question often needs both a weather lookup and a time zone lookup, so she starts writing a planner that splits each question into separate requests.

That planner may be unnecessary. Claude can request several tools in a single response, a behavior called parallel tool use. Claude 4 and later models do this by default whenever a request benefits from multiple tools. The response has a `stop_reason` of `tool_use` and can hold several `tool_use` blocks, one per call.

She can send the whole question with both tools defined and handle every block that comes back. If she sees fewer simultaneous calls than she wants, prompting is the lever. Across all Claude models, targeted wording makes parallel calls more likely.